**The Backgrounds bullet of `<frontend_aesthetics>`**

Backgrounds are the last of four focus areas in `<frontend_aesthetics>`, a system prompt snippet that Anthropic supplies for frontend design with models such as Claude Opus 4.5 and Claude Opus 4.6. The instruction to Claude is:

```text
- Backgrounds: Create atmosphere and depth rather than defaulting to solid colors. Layer
CSS gradients, use geometric patterns, or add contextual effects that match the overall
aesthetic.
```

Three techniques are on offer: layered gradients, geometric patterns and contextual effects. The bullet does not forbid a solid color; what it discourages is reaching for one by default.